**Keeping Claude Code cloud sessions inside your network**

By default, a Claude Code cloud session executes on cloud infrastructure managed by Anthropic. Some cloud sessions have to run within an organization's own network instead. An organization on a Team or Enterprise plan can meet that need by deploying runners. A user then starts a cloud session, selects the organization's environment, and Claude runs on infrastructure the organization owns. Claude Code calls this option self-hosted environments.